**Three bad habits and their corrections in a weekly or monthly report**

The gotchas file of the report-builder skill in Anthropic's Small Business plugin pairs each mistake with a corrected version. Three of the pairs are compared here.

**Responding to a request for a saved report.** In the bad version, an owner says "Run the Monday report." and Claude replies, "Sure — which metrics would you like, and what period should it cover?" In the good version, Claude reads `saved_reports.md`, finds the report and runs it, beginning "Monday operating pack — week of Jul 20...". The skill tells Claude always to read that file first. Its promise to the owner is "describe it once," and asking the same questions every month breaks the promise until the owner stops using the skill.

**Comparing periods.** The bad version, run on July 27, shows sales of USD 21,400 as down 19% against June, although June was a full month and July was unfinished. According to the file, owners have made staffing decisions on this kind of false drop. The good version labels the USD 21,400 as month-to-date through Jul 27 and sets it beside June through the 27th, USD 19,800, which makes it up 8%. Identical data supports the opposite conclusion.

**Listing locations.** The bad version shows Salem at USD 18,200 and Eugene at USD 19,000 and omits Portland, which appeared the week before, so the owner suspects broken data. The good version keeps Portland as a row with USD 0 and the note "no sales recorded this period." The skill's reasoning is that a zero tells the owner something, whereas an absent row is only noise.